The deployment object is what Claude Managed Agents (beta) returns when a scheduled deployment is created. Its ID has the `depl_` prefix, and its fields include `status`, `paused_reason` and `schedule`. Inside `schedule` are `last_run_at` and `upcoming_runs_at`; the latter lists the next fire times and is the field to check for correct parsing.

```json
{
  "id": "depl_01xyz",
  "status": "active",
  "paused_reason": null,
  "schedule": {
    "type": "cron",
    "expression": "0 20 * * 5",
    "timezone": "America/New_York",
    "last_run_at": null,
    "upcoming_runs_at": ["2026-05-09T00:00:00Z", "2026-05-16T00:00:00Z", "2026-05-23T00:00:00Z"]
  }
}
```